**Q: Am I right that the Ontra plugin for Claude only handles questions about agreements?**

No, its range is wider than that. Agreements are one of seven subjects that Ontra's Claude marketplace listing names for the Ontra MCP Server, which lets you query your Ontra data from Claude and other AI tools. The other six are legal entities, ownership structures, funds, people, tax classifications and jurisdictions. The listing ends its list with "and more", so those seven are examples rather than a complete inventory. A user could therefore ask about a fund, about the tax classification or jurisdiction of a legal entity, or about an ownership structure, with each question directed at the data held in Ontra.